A Console Admin API key that leaks while **Allow API keys to perform sensitive actions** is on can give an outsider lasting access to a Claude Console organization. That setting lets API keys send Admin API requests that change who has access. The person holding the key could invite themselves as an admin, and they would stay in the organization even after the key is deleted.